`https://identity.anthropic.com/users/jwks.json` is where the signing keys for signing in with Claude (beta) are published. It is the value of `jwks_uri` in the discovery document, which lives at this address:

```
https://identity.anthropic.com/users/.well-known/openid-configuration
```

An app should read the keys from that `jwks_uri` location instead of hardcoding the keys in its own code.